Pairing a Slack workspace with Claude Tag, or disconnecting one, takes an Owner of the Claude organization. So does editing channel name patterns and the bundles on them, changing **Channels Claude can search**, flipping **Allow direct messages** or **Enable Claude Tag in Slack**, and changing the restriction toggle that decides who in the workspace can use Claude. None of these can be handed off through the Enterprise plan's **Claude Tag Admin** custom-role permission.